**Decision guide: only long replies fail**

Your self-hosted Claude Managed Agents server calls the model through a model gateway. Short replies arrive, and long ones fail. Two different fixes exist, and the right one depends on whether your replies stream.

**Question 1: Which provider does the server use?**

With any provider other than `gateway`, replies stream. Go to fix A. With the `gateway` provider, continue to question 2.

**Question 2: Is the `gateway` provider's `streaming` setting off?**

The setting is `inference.gateway.streaming`. Check the format as well as the explicit value, because streaming is off by default for the `bedrock-invoke` and `vertex-raw-predict` formats. If the setting is on, go to fix A. If it's off, go to fix B.

**Fix A: replies stream**

Turn off buffering in the model gateway. If the gateway doesn't let you do that, turn off streaming instead. Streaming can be off only on the `gateway` provider, so a server on another provider has to switch first, after removing the settings that `gateway` doesn't accept.

**Fix B: replies don't stream**

Raise the read timeouts of the model gateway and of its proxies until they match `limits.model_call_timeout`, which is 20 minutes by default.

| Replies | Change to make | Fallback |
|---|---|---|
| Streamed | Turn off gateway buffering | Turn off streaming |
| Not streamed | Raise gateway and proxy read timeouts | — |

If you take the fallback in fix A, raise the read timeouts as in fix B before you set `inference.gateway.streaming` to `false`.